**Finding Claude Code's log files**

After you turn on debug logging in Claude Code, such as with the `--debug` flag at startup or the `/debug` command, the session's logs are written to `~/.claude/debug/`. Running `claude remote-control` produces per-session logs elsewhere, in a folder that remains under `~/.claude` even if you have set `CLAUDE_CONFIG_DIR` to relocate your configuration. That folder is `child-logs/`. Neither kind of log is kept past the `cleanupPeriodDays` retention period, 30 days by default.